**Nothing to list yet, but the method is still required**

A logistics startup is preparing its Model Context Protocol (MCP) server to offer workflow instructions to agents. The first shipping guide will not be written for another month. The backend engineer, Ingrid, plans to announce support now and skip the catalog handler until there is something to put in it.

SEP-2640, the MCP Skills Extension proposal (created 2026-04-23), does not allow that shortcut. A server that declares the `io.modelcontextprotocol/skills` extension MUST implement `skills/list`, the method that returns the skills (directories with a `SKILL.md`) that the server serves. The result, however, MAY be empty. Ingrid writes the handler today and returns no entries:

```json
{
  "jsonrpc": "2.0",
  "id": 4,
  "result": {
    "resultType": "complete",
    "skills": []
  }
}
```

Entries can follow once the guides exist. SEP-2640 has Final status and is preserved as a historical record, so the current MCP specification is the authority on later changes.